# Post-incident review: blank replies from a Claude Fable 5.2 chat widget

**What happened.** A team changed its widget's model from `claude-fable-5-1` to `claude-fable-5-2` and left everything else alone. The widget ran at the default `high` effort with a small `max_tokens`, and its system prompt ended with this line:

```text
answer directly without deliberating
```

Some users then saw empty replies. The logged responses held a `thinking` block, no text, and `stop_reason: "max_tokens"`.

**Cause.** Tokens spent on thinking count toward `max_tokens`. Claude Fable 5.1 usually follows a line like the one above, and the widget's tight limit had depended on that. In Anthropic's testing, such a line didn't stop Claude Fable 5.2 from thinking at `medium` effort and above. The model thought, reached the limit, and had no tokens left for the answer.

**Fixes available.** Either change leaves room for text:

- Raise `max_tokens` so that it covers thinking as well as the reply.
- Choose a lower effort level. Effort is the parameter that controls how deeply Claude Fable 5.2 thinks.

The team raised the limit first to restore service. It also deleted the prompt line, because effort is the control to use when less thinking is wanted on Claude Fable 5.2.

**Steps the migration skipped.** A move to Claude Fable 5.2 includes an effort sweep, which means running your own evals across effort levels again. It also includes new baselines for cost and latency, and a review of system prompts, skills and other instructions written for earlier models. The prompt review could have flagged the line, and the evals could have exposed the empty replies before release.

**Actions.**

1. Run the effort sweep on the widget's evals and pick a level from the results.
2. Record cost and latency at that level.
3. Read every carried-over instruction for wording that asks for less thinking.